Volunteers at a neighborhood community center hear the same story often: someone has a serious civil legal problem and cannot afford a lawyer. The coordinator, Elena, is deciding which visitors might be pointed to a legal guidance plugin for Claude, and she needs to know whom it was designed to serve.

The Courtroom5 listing in the Claude marketplace states its audience directly. It says Courtroom5 is built for self-represented homeowners facing foreclosure, employees fired in retaliation, defendants in debt collection lawsuits, and others priced out of legal representation. "Self-represented" means appearing in court without an attorney. The list is open-ended, so a visitor whose civil matter is none of the three named kinds may still fit the last group if cost keeps them from hiring a lawyer. Courtroom5's tools cover serious civil matters across all 50 US states.